Someone hands you a key's full resource name, `projects/<your-project-id>/locations/<region>/keyRings/<your-keyring-name>/cryptoKeys/<your-key-name>`, and asks you to add the Anthropic organization label so that the Google Cloud KMS key can serve as a customer-managed encryption key (CMEK) for Claude. That string gives you every value except one, the lowercase Anthropic organization ID. The gcloud CLI command that adds the label, without dropping the key's current labels, is `gcloud kms keys update`:

```bash
gcloud kms keys update <your-key-name> \
  --project=<your-project-id> \
  --location=<region> \
  --keyring=<your-keyring-name> \
  --update-labels=anthropic-org-<ORGANIZATION_UUID>=true
```